Early customers of a product that uses Linked billing (in beta on Claude Platform OAuth) may still hold no tokens of their own, since their approval covered only the deprecated `org:billing_attribution`. That can be fixed in three ordered steps. First, enable `billing:attribution` under **Billing** and **Offline access** on the OAuth app's **Permissions** tab. Second, confirm that the app has a default workspace. Third, send the customer through approval once more, this time requesting `billing:attribution offline_access`.